A grant-finding agent for small charities searches the web, runs code to score matches, and handles some work in bulk. Its developer has one lump figure and can't tell which activity drives it.

On `GET /v1/organizations/analytics/cost` in the Usage and Cost Analytics API, each `group_by[]` value uncovers a different slice. Grouping by `token_type` shows the cache split in money. With `cost_type`, the charges for `web_search`, `code_execution` and `session_usage` come back as rows of their own. Adding `service_tier` reveals what already goes through batch processing.

```
GET /v1/organizations/analytics/cost?group_by[]=model&group_by[]=cost_type&group_by[]=token_type&group_by[]=service_tier
```

The `amount` values are cents. One exception applies: a Claude Enterprise organization can't split by service tier, so the batch-share view doesn't exist for it.